Six environment variables cover signing, meeting identity, role and host authorization for a macOS app built on the Zoom Meeting SDK: `ZOOM_SDK_KEY`, `ZOOM_SDK_SECRET`, `ZOOM_MEETING_NUMBER`, `ZOOM_MEETING_PASSWORD`, `ZOOM_ROLE` and `ZOOM_ZAK`. A developer who wants them in one place can find them in the macOS Meeting SDK environment variables reference, which ships with the Zoom plugin for Claude in the `partner-built/zoom-plugin` directory of the anthropics/knowledge-work-plugins repository on GitHub.